The maintainer of a code-review bot notices that one kind of agent notification sometimes makes her handler return a 500. She worries that a hidden counter of failures will soon cut off all deliveries.

No delivery count is involved. A Claude Managed Agents webhook endpoint (beta) is disabled for failures when deliveries fail continuously over a sustained period. What counts is how long the endpoint has been failing without interruption. In that case its `disabled_reason` becomes `auto-disabled after sustained delivery failures`.

A single `2xx` response resets the window, so one intermittently failing event cannot disable her endpoint. The bug still deserves a fix for another reason: each event gets up to three delivery attempts per endpoint and is dropped after the last one fails.